**Our Compliance API Activity Feed has both `anthropic_actor` and `system_actor` entries. How do they differ, and can I find out which Anthropic employee acted?**

`anthropic_actor` means that Anthropic acted on your organization, through internal tooling for example. It has an `email_address` field, but the value is always `null`. The field exists only to keep the shape consistent with `user_actor`, since Anthropic operators aren't represented by individual email, so it won't identify a person.

`system_actor` denotes automated background processing by Anthropic systems, running with no user or customer credential. Its `service` field gives the name of the automated process when that is known. The field is nullable, so handle entries where no name is supplied.